**The Claude for Government tenant admin portal**

The tenant admin portal in Claude for Government is the place where tenant administrators handle everything that spans all of the teams in their agency that use the service. Its scope covers five areas: identity and sign-in, the routing of users into organizations, seats, spend caps, and product settings that hold across the whole tenant. A setting changed here affects the agency's deployment as a whole, not a single team.